**Q: New user here. Some lines in my Claude Code conversation begin with a little ∷ symbol. Is something broken?**

The symbol itself is intentional. Claude Code 2.1.337 (December 4, 2026) changed most warnings, errors and notices in the conversation to start with a ∷ mark. The purpose was to make those messages easier to tell apart from Claude's replies.

The mark covers three kinds of message, so read the text after it to learn whether you're looking at an error, a warning or just a notice. The change applied to most such messages and not to all of them, which means that a line without ∷ can still be a warning, error or notice.